**Planning Note: Running Claude Workshops Across Africa**

*Goal.* An education nonprofit wants to hold hands-on Claude workshops and must pick host countries where participants can access Claude.

*Reference.* The Claude Help Center article titled "Where can I access Claude?" names the supported locations. Forty-five African countries appear there, grouped here by region for planning.

*North and West Africa.* Four North African hosts are possible: Algeria, Egypt, Morocco and Tunisia. West Africa offers fifteen: Benin, Burkina Faso, Cabo Verde, Côte d'Ivoire, Gambia, Ghana, Guinea, Guinea-Bissau, Liberia, Mauritania, Niger, Nigeria, Senegal, Sierra Leone and Togo.

*Central and East Africa.* Claude is accessible in Cameroon, Chad, Congo (Brazzaville), Equatorial Guinea, Gabon, and São Tomé and Príncipe. To the east, Burundi, Djibouti, Kenya, Rwanda, Tanzania and Uganda are supported, together with the Indian Ocean countries Comoros, Madagascar, Mauritius and Seychelles.

*Southern Africa.* Ten countries qualify: Angola, Botswana, Eswatini, Lesotho, Malawi, Mozambique, Namibia, South Africa, Zambia and Zimbabwe.

*Names to read carefully.* Several entries look alike and refer to different countries. Niger and Nigeria are both supported, as are Mauritania and Mauritius. Guinea, Guinea-Bissau and Equatorial Guinea each have an entry. The Congo entry is written as Congo (Brazzaville).

*Decision.* The first round uses Senegal, Rwanda and Namibia, one host from each regional group, because all three are locations where Claude is available.